A recruiter wants to find past interview meetings through Claude and then open the materials attached to them. His IT contact asks exactly which permissions the access token must carry for those two jobs.

The partner-built Zoom plugin's MCP error reference reports the exact missing-scope errors observed in testing, where a scope is a named permission on the token. For the Zoom MCP tool `search_meetings`, the error named `meeting:read:search`. For `get_meeting_assets`, it named `meeting:read:assets` or `meeting:read:assets:admin`.

The two tools asked for different scopes, so the IT contact checks the token for `meeting:read:search` and for one of the two assets scopes. The reference's debugging checklist adds a reason to match these strings precisely: it says to verify the exact MCP-specific scopes, not just adjacent REST scopes.